**Running the command that Claude Code has highlighted**

Once Claude Code has highlighted the slash command you want in the `/` menu, one keypress runs it, with no need to type out its exact name. Check for the highlight first, because a misspelled name leaves nothing highlighted and the same key would send your misspelling unchanged. The rules for which suggestion gets highlighted need v2.1.236 or later. The key that runs the highlighted suggestion is `Enter`.